**Trace: one `navigate` call from request to result**

Suppose an agent built with the beta browser toolset, in Anthropic's Python or TypeScript SDK, is asked to open example.com and report its heading. The model is `claude-opus-5-6`. The developer has configured a URL policy for `navigate` and has supplied a driver, the component that operates the browser.

1. **Claude makes a call.** The browser use tool lets Claude navigate, read and interact with webpages, and opening the page calls for `navigate`.
2. **The SDK runs the configured checks.** Here that means the URL policy. An approval callback is another check that a developer can configure.
3. **A passing call goes to the driver.** A call that fails a configured check is not sent on, so the driver never acts on it.
4. **The driver operates the browser** and returns its output.
5. **The SDK builds the `tool_result`** from whatever the driver returned.
6. **The loop continues.** The SDK's tool runner can run this agentic loop, so the developer does not have to write it.

Step 4 is the one performed by the component that the developer brings. Steps 2, 3 and 5 belong to the SDK, although the developer chooses which checks it runs.

A desktop agent follows the same path with the computer toolset, which is also in beta. In that case Claude works through the computer use tool: it receives screenshots of the desktop and uses the mouse and keyboard. The driver operates a desktop instead of a browser, and the SDK still sits in between, forwarding the calls that pass the checks.